**Claude Code v2.1.302 and compaction for the server check**

v2.1.302 marks a change in how Claude Code treats long conversations in auto mode, the permission mode in which a classifier checks actions. Before v2.1.302, on a direct connection to the Anthropic API, Claude Code didn't compact a conversation that had grown too long for the server's check. Compacting means shortening the conversation, which you can also do yourself by running `/compact` at the Claude Code prompt.